Picture an application server in the middle of two conversations. On one side it trades messages with Claude. On the other it connects to servers that offer tools, prompts and resources and that reach outside services such as GitHub. This is the basic architecture of the Model Context Protocol (MCP): the servers offering the tools are MCP Servers, and the developer's server that connects to them is the MCP Client.